A later `last_activity_date`, additional users, and larger `message_count` and `distinct_conversation_count` values could appear in List User Activity with the `project_id` filter, for data from November 20, 2026 (UTC) on. In Get Chat Project Usage, those two counts and `distinct_user_count` could rise, and more projects could be listed. The cause was the counting of most previously omitted project chat messages, for example ones sent once a chat had moved into a Cowork cloud session. This was the Claude Enterprise Analytics API project activity fix, scheduled for November 24, 2026, which left earlier days unchanged.